**`agent.thinking` event (List Events, Amazon Bedrock, beta)**

`agent.thinking` indicates that a Managed Agents agent is making forward progress through extended thinking. It works as a progress signal and carries no content. The event returned by List Events on Amazon Bedrock has just three fields: `type`, `id` and `processed_at`, the last being the time the thinking was produced.

```json
{
  "type": "agent.thinking",
  "id": "sevt_01ABCDEFGHJKLMNPQRSTUVWX",
  "processed_at": "2025-01-15T10:30:00Z"
}
```